**I allowlisted the exact path of Claude Desktop's helper binary in our endpoint security tool. That's a one-time fix, right?**

Not reliably. The agent helper, the signed binary that Claude Desktop launches to run chats, tasks, and Code sessions, has a path containing a `<build-id>` folder. That folder's name is 12 characters long and is different for each build of the helper, so a rule written for today's exact path won't match the next build. Allowlist the helper by its signing identity instead of its path. A rule based on signing identity keeps working across Claude Desktop version updates.